Cheaper requests paired with fewer correct answers do not qualify as an optimization of Claude API spend. Picture a team that steps down one model tier, repeats its eval trials, and finds that cost per task fell while the pass rate fell too. The right move is to undo that change and record why it was rejected. That is the revert half of the keep-or-revert decision applied to each cost lever.